**After a mid-stream Fable 5 block, my next API call breaks. What am I keeping that I shouldn't?**

*Claude Fable 5's safety classifier cut off a streaming response partway, the fallback to Opus 4.8 took over, and I saved all the content blocks into history like I always do.*

Leave out the blocks that came before the fallback. When a classifier block hits mid-stream, omit any `thinking`, `tool_use` or other blocks that appear ahead of the fallback point. Two of them cause specific trouble:

- A `tool_use` block that was cut off is unparseable JSON.
- Thinking blocks written by another model break the next call.

If you are continuing without server-side fallback, use the `fallback_has_prefill_claim` grant from `stop_details` instead of pasting the partial response into a completed assistant turn.